**Briefing: Claude Tag, Anthropic's Slack teammate**

*What was announced.* Anthropic's changelog entry of June 23, 2026 said that Claude Tag was now available in beta. Anthropic described it as a new way for teams to work with Claude, "starting in Slack." The entry lists Slack as the surface, meaning the place where the product is used.

*Who can use it.* The beta is for customers on two account types, Team and Enterprise.

*How it works.* Anthropic presents Claude Tag as bringing Claude into Slack as a teammate. The team decides which Slack channels Claude may access, and it connects Claude to its tools, data and codebases. After that, anyone in one of those channels can tag @Claude, which means mentioning it by that handle in a message, and hand it a task. The person who delegates the task can turn to other work in the meantime.

*What it replaces.* Claude already had a presence in Slack through an app called Claude in Slack. Claude Tag replaces that app. According to the June 23, 2026 announcement, admins could opt in to migrate within 30 days.

*In one line.* Claude Tag is a beta for Team and Enterprise customers that succeeds the Claude in Slack app and lets channel members delegate work by tagging @Claude.